Every Monday, a podcast producer named Kofi opens Claude Cowork, pastes his show's formatting rules and a link to the guest page, and asks for the same weekly rundown.

A project in Claude Cowork holds each of these pieces, because every project has four things of its own:

- **Instructions** add tone, formatting, or rules that help guide how Claude works on all tasks in the project.
- **Scheduled tasks** are recurring tasks specific to the project.
- **Context** is a local folder, a linked chat project, or a pasted URL for Claude to reference.
- **Memory** is the context Claude remembers from work within the project.

Kofi puts his formatting rules in the instructions, pastes the guest page URL as context, and sets up the weekly rundown as a scheduled task.